# How to grant Microsoft Graph consent for Claude for Outlook

Claude for Outlook, the add-in that brings Claude into an Outlook inbox and calendar, reads mail and calendar data through Microsoft Graph. Before it can do that for an organization, the Microsoft 365 tenant needs a one-time consent grant. This grant covers the whole tenant and is a separate step from deploying the add-in through Integrated apps.

**1. Find an eligible administrator.** A Global Administrator or a Cloud Application Administrator can give the consent.

**2. Open the admin consent link.** Use a browser where that administrator is signed in to the Microsoft 365 tenant:

```
https://login.microsoftonline.com/organizations/v2.0/adminconsent?client_id=c2995f31-11e7-4882-b7a7-ef9def0a0266&scope=https://graph.microsoft.com/Mail.ReadWrite%20https://graph.microsoft.com/Calendars.Read%20https://graph.microsoft.com/User.Read%20offline_access&redirect_uri=https://pivot.claude.ai/auth/callback
```

**3. Read the permissions screen.** Microsoft lists four permissions:

- `Mail.ReadWrite`
- `Calendars.Read`
- `User.Read`
- `offline_access`

**4. Select Accept.** From that point, every user in the organization can use Claude for Outlook with no additional Microsoft prompts.

**5. Expect a redirect.** After consent, the browser goes to `pivot.claude.ai`. That redirect carries the outcome of the consent and nothing more. It never includes a token or an authorization code.

There is no waiting period for the grant, which takes effect immediately. The delay of up to 72 hours belongs only to the rollout of the add-in itself.